**`GET /rest/api/3/myself` and the user lookup endpoints**

`GET /rest/api/3/myself` returns the authenticated user in the Jira Cloud REST API, and the `jira-api` skill in Anthropic's anthropics/claude-tag-plugins repository calls it a good sanity check. Three neighbouring endpoints look up other people:

```
GET /rest/api/3/user           # one user; param: accountId
GET /rest/api/3/user/search    # params: query, maxResults
GET /rest/api/3/users/search   # all users; paged with startAt/maxResults
```

On `/user/search`, the `query` parameter matches a name or an email.